**What can Claude actually do with my Gmail once it's hooked up? Just read, or more than that?**

It can do more than read. The Gmail connector, which links your Google account to Claude, lets Claude search your email and answer questions from what it finds. Claude can also draft, send, reply to, forward, and label messages, move them to Trash, or mark them as spam.

Be aware that these actions don't always wait for you. In some settings, such as the **Auto** permission mode, Claude can send and change email without asking first. If you want to approve each change yourself, review your approval settings (**Permission mode**, the connector's **Tool permissions**, and scheduled task modes) before you start.